An operations lead at a bike-share company, Dmitri, retrieves a week-old session to see how the agent was set up when that run began. He is unsure what moment the agent details in the response describe.

The beta Claude Managed Agents API for Amazon Bedrock describes these details with the object `BetaManagedAgentsBedrockSessionAgent`. It is the resolved `agent` definition for a `session` on Amazon Bedrock, and it is a snapshot of the `agent` at `session` creation time. The snapshot was taken when Dmitri's session was created. To read it, he retrieves the session by its ID:

```
GET /anthropic/v1/sessions/{session_id}
```

The list of sessions would not serve his purpose, because there the agent appears with its ID and version only.